# Questions users ask about Chat in Claude Desktop on 3P

Chat is the conversational surface for quick questions and drafting in Claude Desktop on third-party (3P).

**Where is my chat history kept?**
It is stored on your device. Claude Desktop syncs nothing to a server, and no server holds an index of your past conversations.

**Does that mean nothing leaves my computer?**
No. Conversations run against the inference provider that your organization configured. Whatever Claude reads becomes part of the conversation, and the conversation goes to that provider.

**Can Claude look at a conversation I had last week?**
In Claude Desktop 19.56994.0 or later it can. Claude is able to search and read your other chats and tasks on the device, and it doesn't have to ask first. Text that it reads this way joins the current conversation like anything else it reads. This access can be turned off.

**I paused memory. Is it off everywhere right away?**
Chat doesn't use memory, the notes that Claude keeps across chats and tasks, while memory is paused. A conversation that was already open doesn't always stop at once, however.

**I started a chat during the pause and then turned memory back on. Does that chat use memory?**
On Claude Desktop 20.24353.0 or later, yes. A conversation begun during a pause starts using memory once you turn it back on.

**Why am I asked to sign in when I use a plugin's tools?**
A marketplace plugin or a user-added plugin can bundle a remote MCP server, which Claude can use in a conversation that loads the plugin. If that server requires OAuth sign-in, you sign in before Claude uses it.